**Search Result Content Blocks and Documents in tool results**

Search Result Content Blocks gained support in the Anthropic Python SDK with version 0.57.0, released on 2025-07-03. Version 0.62.0 (2025-08-08) also listed search result content blocks as an API feature. Documents in tool results were a separate addition, supported from version 0.66.0, released on 2025-09-03. A Python project on 0.57.0 has the search result blocks but came two months before support for Documents in tool results.